"Use async tools safely" is the guidance to read before building with async tools, the beta Claude Managed Agents feature that lets an agent keep working while its tool calls run. It matters most when a tool takes a risky step, such as a deploy or a payment. It is also meant for applications that rely on approvals.